In VS Code, a backend developer is happy with the code Claude wrote, but the last ten chat messages wandered off into an unrelated debate. He would like the chat to end before the detour while his files stay put.

The Claude Code VS Code extension has an option for this. In the chat panel he hovers over the first message of the detour, clicks its rewind button, and chooses **Rewind session to here**. The session is replaced with a copy that ends before that message, and code changes remain intact.

The later messages can still be read. He opens the original session under **Archived sessions**.

This option requires Claude Code v2.1.339 or later with the **New Look** setting on, so he checks both if he can't use it.